**Does the commerce agents blueprint come with anything for Claude Code?**

Yes. Anthropic's commerce agents blueprint includes a Claude Code plugin. The blueprint is the working reference that Anthropic announced in its changelog on Sep 2, 2026 for building two kinds of commerce agent with Claude: a shopping agent that acts for the customer and a merchant agent that acts for the store. The Claude Code plugin is part of that blueprint. Anthropic also points to a companion guide, which covers the architecture, techniques for latency and cost, and how to evaluate an agent.